**How should a runner-managed Python tool signal failure and describe itself?**

Raising an exception such as `ValueError` is enough to signal failure, because Claude's tool runner (`client.beta.messages.tool_runner()`, beta) does the error wrapping. A successful call hands back a string, which `json.dumps(...)` can build. Description comes from a docstring with a summary line and an `Args:` entry per parameter, and from type hints, with `None` defaults on optional arguments. Together these conventions are the idiomatic form of a `@beta_tool` function in the Anthropic Python SDK.

```python
@beta_tool
def create_calendar_event(
    title: str,
    start: str,
    end: str,
    attendees: list[str] | None = None,
    recurrence: dict | None = None,
) -> str:
    """Create a calendar event with attendees and optional recurrence.

    Args:
        title: Event title.
        start: Start time in ISO 8601 format.
        end: End time in ISO 8601 format.
        attendees: Email addresses to invite.
        recurrence: Dict with 'frequency' (daily, weekly, monthly) and 'count'.
    """
    if attendees and len(attendees) > 10:
        raise ValueError("Too many attendees (max 10)")
    return json.dumps({"event_id": "evt_123", "status": "created", "title": title})
```